**The `status` object of a Claude Academy enrollment**

`status` on a Claude Academy enrollment returned by the Admin API is an object, and its `type` says how far the member got in the course:

```json
"status": {
  "type": "in_progress"
}
```

Only when `type` is `completed` does the object have a `completed_at` field. It gives the UTC time at which the member completed the course, or `null` if that date isn't known. `completed` is final, so an enrollment that reaches it stays there.